**Extended thinking only, plus effort: which model is that?**

A project that needs the Claude API's effort parameter, for tuning token spend, on a model offering only extended thinking has exactly one candidate. That candidate comes with a warning. Platforms operated by Anthropic have deprecated it, while platforms operated by partners decide independently when to retire it, so its remaining lifetime depends on where it is accessed. The model is Claude Opus 4.5.